Anthropic's 2026 State of AI Agents Report found that AI assistance with coding was nearly universal, with more than 9 in 10 organizations using it. It also reported that 86% had gone beyond experimentation and were deploying AI coding agents for production code. Enterprises led that adoption at 91%, compared with 83% for small and mid-sized businesses.